Tennr, a patient orchestration platform, rolled out Claude Tag (Anthropic's beta Slack teammate) quickly because it only allows protected health information (PHI) in a limited set of private channels, Anthropic's September 2026 article said. Per-channel scoping made approval easy. "In the offer tool channel, we want Claude to be proactive: fix problems, modify code, skip PR reviews, and ship," said Abe Griffiths, VP of Business Operations and Strategy. He called that posture wrong for a Product or Eng channel, and said channel-by-channel lines gave Claude real autonomy where risk was low without granting it everywhere.